Five parts of the US Code of Federal Regulations are cited by number in one of the two compliance statements an author can choose in the NIH/FDA protocol template: "45 CFR Part 46, 21 CFR Part 50, 21 CFR Part 56, 21 CFR Part 312, and/or 21 CFR Part 812". The same wording invokes ICH GCP (International Conference on Harmonisation Good Clinical Practice). It confirms Human Subjects Protection and ICH GCP Training for the NIH-funded investigators and site staff who conduct, manage or oversee the trial. This is the first example statement in the template used by Anthropic's clinical-trial-protocol skill.